**When the kernel or AppArmor blocks the Claude Science sandbox**

On Linux, the sandbox of the old Claude Science desktop app relies on bubblewrap (`bwrap`) creating user namespaces, and either the kernel or an AppArmor profile can forbid that. Lifting the restriction requires `sudo`, so an administrator has to make the change. The relevant settings for Ubuntu, Debian and other distributions are named in the error text, which `claude-science serve` prints as `Sandbox unavailable: bwrap cannot create unprivileged user namespaces` when it stops.